Anyone reusing material from the Anthropic DevRel team's Claude Code playground has two places to check for license terms. A given entry may bundle third-party components that carry separate licenses, and the entry itself notes them. The repository as a whole, anthropics/claude-code-playground on GitHub, falls under Version 2.0 of the Apache License.